To help raise service quality, a European digital bank has Claude review thousands of daily customer conversations, producing summaries and spotting trends behind the scenes. On the customer side, the same bank runs a virtual assistant that answers instantly, at any hour, in five languages. Anthropic's customer story describes both arrangements at N26.